**Adding a second EFS region without a second key**

A platform that already encrypts its `us` records with its own key and also uses `eu` doesn't have to create another key for Enterprise Frontier Safeguards (EFS, beta) on Google Cloud, since a single key can cover multiple regions. What it must repeat is the set of access grants, this time for `eu`. The key's location should suit the platform's data residency rules. The key itself is a Cloud KMS key, produced in a key ring by `gcloud kms keys create` with `--purpose=encryption --protection-level=hsm`.